Before an administrator switches models, a warehouse-inventory assistant should display a checklist of what the chosen Claude model offers, including whether it can look at shelf photos. The developer knows which features she cares about and needs to find where each answer lives.

The Claude Models API puts them under `capabilities` on the model object, each path ending in `supported`. Vision is `capabilities.image_input.supported`. Adaptive thinking sits deeper, at `capabilities.thinking.types.adaptive.supported`. Structured outputs and context management are at `capabilities.structured_outputs.supported` and `capabilities.context_management.supported`. Because `capabilities` can be `None` in the Anthropic Python SDK, the code guards it first. Here `client` is the SDK client and the model is Claude Opus 4.8:

```python
m = client.models.retrieve("claude-opus-4-8")
if caps := m.capabilities:
    checklist = {
        "vision": caps.image_input.supported,
        "adaptive thinking": caps.thinking.types.adaptive.supported,
        "structured outputs": caps.structured_outputs.supported,
        "context management": caps.context_management.supported,
    }
```